**Does a mature extension switch itself on?**

Lena administers a company's Model Context Protocol (MCP) deployment. She reads that `ext-apps` and `ext-auth` are now labelled Stable and worries that the label means they become active automatically. A colleague has the opposite complaint: he expected a finished extension to work without any step on his part.

SEP-3392, "Extension Lifecycle" (created 2026-09-25, Final), answers both of them. MCP extensions stay disabled by default at every stage of the lifecycle: Experimental, Beta and Stable alike. An implementer has to opt in deliberately before using one.

Reaching a later stage changes which protocol changes are allowed, who approves them and what stability to expect, but it does not change the default. The rule is one of the SEP's security controls, needed because Experimental and Beta extensions iterate without Core Maintainer review.